Claude Opus 4.8's default design style of cream backgrounds and serif type is persistent. Generic instructions such as "don't use cream" or "make it clean and minimal" tend to move the model to a different fixed palette instead of producing variety. Two approaches work reliably: specify a concrete alternative design, or have the model propose options before it builds.